**Plan Review: An Engineering Team's Agent Rollout**

An engineering manager circulated the draft below. The review comments measure it against Claude Academy's guidance on building effective human-agent teams, meaning teams where people and AI agents work together.

> **Draft plan**
> 1. Spend next quarter planning, then roll agents out to the whole department.
> 2. Find some way for an agent to work from our Slack channels.
> 3. Sam will build our team's agent, which needs its own tools and memory.
> 4. Goal: "ship better software." The agent can refine the goal for us, and I'll keep it in my notes.

**Comment on item 1.** The plan starts late and large. Claude Academy's getting-started checklist covers a team's first two weeks, and its advice runs the other way: start soon, but start small.

**Comment on item 2.** A product exists for this need. Claude Code in Slack gives engineering teams an agent that works from the team's Slack channels.

**Comment on item 3.** Sam should look at Claude Managed Agents, which is a way for Claude to run an agent with its own tools and memory. The Academy tutorial "What is Claude Managed Agents?" takes four minutes and is aimed at whoever will build the team's agent.

**Comment on item 4.** Three changes are needed to make this a north star, the course's term for an ambitious goal that is measurable.

- "Ship better software" cannot be measured, so rewrite it as a goal that can be.
- Setting the goal is the job of people. Agents help work towards it.
- Private notes are the wrong home. Write the north star down and pin it where the agent can read it.